The billing cycle of a Claude Team plan sets both when the regular charge happens and which seats it counts. Anthropic charges the payment method on file at the beginning of the cycle. The amount depends on the number of seats on the plan at that starting point. A plan that holds 12 seats when its cycle begins, for example, is charged an amount based on 12 seats.